**Q: I'm new to Anthropic's healthcare plugin. What sort of thing should I ask for if I want the clinical-note-extract skill to be used?**

Ask for information to be pulled out of clinical text. The skill, part of the anthropics/healthcare repository, lists example requests in its description: "extract [variables] from this note", "abstract this chart", "pull structured data from these notes" and "what does this note say about [field]". The bracketed words stand for whatever variables or field you care about. It is also meant for larger jobs where you are building a chart-abstraction, registry or cohort dataset from unstructured clinical text, so it covers a question about one note as well as dataset construction.